An IT administrator, Henrik, gets two kinds of tickets from Claude Code users behind the company gateway. Some are asked to approve commands, while others see commands refused with no question at all.

Both come from auto mode being unable to check actions, which happens when server-side checks aren't reaching the session and the API has stopped accepting Claude Code's fallback classifier requests. On v2.1.337 or later, Claude Code denies an action instead of asking in these places:

- `-p` runs
- background sessions
- agent teammates' split panes
- Desktop routines
- the Agent SDK, by default

Henrik should also review his own configuration. Claude Code denies instead of asking if `autoMode.soft_deny` or `autoMode.hard_deny` rules come from managed settings or from the `--settings` flag.